OpenCV and PIL are image-processing libraries, and both are examples of what belongs in the container that Claude Fable 5.1 uses when it runs as an agent on vision tasks. The requirement is basic image-processing libraries, with these two given as instances. They sit alongside the raw images or videos in the container, supporting the iterative analyzing, cropping, and visual verification through which the model handles complex inputs such as dense charts best.